# Lab Notebook: A CSV Round Trip Through Claude Managed Agents

**Goal.** Send `data.csv` into a Claude Managed Agents session (beta, Python SDK) and get the agent's summary file back. The `client`, `agent` and `environment` objects already exist.

**Entry 1: upload.** I opened the file in binary mode, `"rb"`, and passed the handle to the files API.

```python
with open("data.csv", "rb") as f:
    file = client.beta.files.upload(file=f)
```

**Entry 2: mount.** The mount is declared while the session is being created, in a `resources` entry that holds the file's ID and a path.

```python
session = client.beta.sessions.create(
    agent=agent.id,
    environment_id=environment.id,
    async_tools={"type": "enabled"},
    resources=[{"type": "file", "file_id": file.id, "mount_path": "/data.csv"}],
)
```

**Entry 3: output location.** The task told the agent to save its summary in `/mnt/session/outputs/`, the directory from which results are retrieved.

**Entry 4: listing.** After `session.status_idle`, the return trip uses the same `client.beta.files` namespace: `upload` handled the inbound direction, while `list` and `download` handle the outbound one. The listing needs the session's ID as `scope_id` and the beta name in `betas`. Indexing trails the idle event by roughly 1 to 3 seconds, and an empty result calls for one or two more tries, so I allowed three attempts in total.

```python
import time

for attempt in range(3):
    files = client.beta.files.list(
        scope_id=session.id,
        betas=["managed-agents-2026-04-01"],
    )
    outputs = [f for f in files.data if f.downloadable]
    if outputs:
        break
    time.sleep(2)
```

**Entry 5: filtering.** `files.data` mixes mounted inputs with the agent's results. The `downloadable` check keeps only the entries worth passing to `client.beta.files.download(f.id)`. When saving them, I build paths from `f.id`, since `f.filename` is untrusted.